Paying to cache almost an entire Claude API conversation on every single request has three possible explanations, and the order of investigation matters. Start with the model: thinking may be enabled on one that strips prior-turn thinking blocks, which invalidates the cache server-side. Next check the turn shape: a turn adding more than 20 positions overruns the 20-block lookback window. Neither case shows up in a payload diff or in cache diagnostics. With both excluded, look for a prefix rewritten upstream of the breakpoint. The symptom throughout is a `cache_creation_input_tokens` value near the full conversation size.